# Five mistaken beliefs about Security posture activities

Each belief below concerns `org_security_control_attestation_updated` activities in the Claude Compliance API Activity Feed. In them, `control` names a security control, meaning one recommended setting or practice, such as `directory_sync_enabled`. An attestation is a person's recorded statement about such a control.

**"`attested` means the control is switched on."** The `action` field describes what happened to the attestation. The value `attested` says that one was recorded for a control that had none. What the attestation says is in `status`.

**"`accepted_risk` means the control is in place."** It means the opposite: under Accepted risk, the control is not in place, and the organization accepts the risk.

**"An empty `data` array shows that the request is broken."** An empty array is valid. Only changes made since the feed began recording these activities for the organization are present, and there are none until an attestation is made or changed. Verify that the organization has these activities, have someone attest to a control, and ask again after a while.

**"A failed scheduled run must resume where it stopped."** When a request still fails after the Compliance API's error-handling retries, end the run. The next one reads its entire 4-hour look-back window. Failures or stops that last beyond 4 hours are covered by the next daily re-read, which looks back 15 days.

**"Stored IDs can be purged on a simple timer."** The IDs kept for deduplication expire relative to a recorded time. Note the start time of every daily re-read that completes, and remove an `id` only when it was stored more than 16 days before the latest of those starts.